**Pin (Plugins API): reliable for uploads, conditional for claude.ai saves**

Pinning, in the Plugins API for Claude Enterprise, keeps members on a chosen plugin version while new builds are checked. It is set by sending `served_version_id` to `POST /v1/organizations/plugins/{plugin_id}`. The guarantee has two strengths. Versions that your own pipeline uploads are held back in every case, so they are stored without being served. A version that an administrator saves in claude.ai is not always held back and can become the served version.